**Q: I left my phone in a taxi and it's gone. The Claude app on it has my bank accounts in Personal Finance. What should I do?**

Log that device out, which you do by managing your active Claude sessions. That is the step to take for any lost device on which you use Personal Finance, the beta feature on Pro, Max, and Ultra plans in the US that shows your linked balances and spending and lets Claude answer questions about them. Personal Finance can only read your accounts; it can't move, manage, or invest your money. You also sign in to your bank through Plaid, the network that connects apps to banks, so Claude doesn't ask for or see your bank password.